Separate resource limits, a separate filesystem, and separate network controls for every agent session are possible when each session gets a brand-new sandbox. Claude Managed Agents calls this arrangement for self-hosted sandboxes the sandbox-per-session pattern. Ten sessions, for example, run in ten fresh sandboxes. Both supported platforms, Claude Platform on AWS and the Claude API, offer Managed Agents as a beta, identified by the header value `managed-agents-2026-04-01`.